Before upgrading a veterinary-supply ordering bot to Claude Opus 5.6, its lone maintainer starts reading through the repository by hand, hunting for spots that alter a conversation between calls.

Claude Code can do that check. On models with preserved thinking, including Opus 5.6, a thinking block is tied to the `system`, `tools`, and messages that preceded it, and changing them fails the prefix check, which can produce a 400 error. Run `claude update` first, then enter this prompt in Claude Code from the repository that builds the requests:

```text
/claude-api preserved-thinking-migration
```

The places to fix are those where code changes `system`, `tools`, or an earlier message from one request to the next. With a different agent, hand it Anthropic's guidance titled "Change tools or instructions without failing the prefix check" and ask it to fix every such place.